API span destinations for OpenTelemetry tracing are among the features where Claude Models on Google Cloud (Anthropic managed) does not simply inherit the first-party Claude API's availability. Their status depends on Anthropic's API tracing documentation page. The feature is available on this Anthropic-operated Google Cloud platform only if that page names the platform. When the page doesn't, treat tracing of API spans to destinations as unavailable there.